**Q: Is there a single dashboard for Claude usage? We have engineers on the API and everyone else on claude.ai.**

The place to look depends on the kind of organization.

Your engineers work in a Claude Console organization, the kind for building with the Claude API. Two pages in the Claude Console show what that organization uses and spends: the Usage page at `platform.claude.com/spending/api-usage` and the Cost page at `platform.claude.com/spending/cost`.

For a Claude Enterprise organization, the kind for using Claude apps such as claude.ai, open the Analytics dashboard in claude.ai at `claude.ai/analytics`. It shows how people use Claude.

With both kinds of organization, you'll use the Claude Console pages for the API side and the Analytics dashboard for the app side.